**Q: On my team, accessibility always ends up as a cleanup pass after the feature ships. Is Deque's Axe Accessibility plugin basically another tool for that end-of-project cleanup?**

No, the plugin's Claude marketplace listing pitches it as the opposite. According to that listing, Axe Accessibility lets your coding agent build, test and remediate accessibility "in the loop," so that accessibility is "never a separate, manual chore." In other words, the agent is meant to check and fix accessibility problems as part of producing the UI, not after the fact. This is the listing's own claim about the product. The workflow behind it today is the Axe MCP Server's scan -> remediate -> verify cycle.